Kofi runs integrations for a travel startup built on the Claude API. Twice now a stored login could not be renewed, and he found out from a customer complaint. He wants to hear about such failures first, and about any stored login being added or removed.

Four vault credential event data types in the Claude API's beta webhooks cover this:

- `BetaWebhookVaultCredentialCreatedEventData`: `vault_credential.created`
- `BetaWebhookVaultCredentialArchivedEventData`: `vault_credential.archived`
- `BetaWebhookVaultCredentialDeletedEventData`: `vault_credential.deleted`
- `BetaWebhookVaultCredentialRefreshFailedEventData`: `vault_credential.refresh_failed`

Each one carries `vault_credential_id` (the credential that triggered the event), `vault_id` (the vault that owns the credential), `organization_id`, `workspace_id` and `id`. Kofi pages the on-call engineer when `type` is `vault_credential.refresh_failed` and logs the other three. His alert quotes `vault_credential_id` and `vault_id`, and it ignores `id`, which is deprecated.